Cache-hit graphs for a furniture-assembly helper dip sharply at busy hours. Every prompt begins with the same long product catalog, stored with prompt caching, and nothing in that catalog has changed. The dips line up with moments when the app drops from accelerated Claude replies to ordinary ones.

The switch itself is the cause. The app normally uses fast mode (`speed: "fast"`) on Claude Opus 5.5 and, after a `429` rate limit error, resends without `speed`. Requests at different speeds do not share cached prefixes, so the standard-speed request cannot reuse the catalog cached by fast requests, and the fallback is a prompt cache miss.

The team can accept the miss as the price of falling back, or stay at fast speed and let the SDK retry. The SDK does so up to two times by default, and the `retry-after` delay for fast mode rate limits is typically short.